Priya, a backend developer, starts Claude Code with `ENABLE_TOOL_SEARCH=auto`, resumes yesterday's session, and runs `/context`. Several tools from her Model Context Protocol (MCP) servers are labeled `(deferred)`, although their definitions add up to less than 10% of the context window. She suspects a broken setting.

Nothing is wrong. Tool search is the Claude Code feature that defers MCP tools and discovers them on demand. In `auto` mode it turns on once the definitions reach the threshold, which is 10% unless `auto:N` sets another percentage. A `(deferred)` or `(loaded on-demand)` label below the threshold means tool search was already on in this conversation and stayed on. The total can fall afterward, for instance while MCP servers reconnect after a resume. Priya doesn't need to change anything, because Claude loads each of those tools when a task calls for it.